Research or computer vision on meeting video, streaming applications, and recordings that carry overlays all share one recommendation in the partner-built Zoom plugin from anthropics/knowledge-work-plugins. So do multi-window layouts, video processing and effects, and custom rendering engines. For each of these, the plugin's Meeting SDK (Windows) skill points to the option in which the app receives raw YUV420 frames per participant and renders them itself. In the Zoom Meeting SDK for Windows that option is called self-rendered and is built on `IZoomSDKRenderer` plus raw data.